Targeted edits to a specific portion of text, whether in source code, a document or a research report, are what Anthropic set out to support for applications where users and Claude work on documents together. Anthropic said this approach uses fewer tokens, lowers latency and improves accuracy. The tool that provides it arrived on March 13, 2025, together with other Anthropic API updates for Claude 3.7 Sonnet, and is named text_editor.